# Where Claude Commerce Agents can run

Claude Commerce Agents is Anthropic's `commerce-agents` repository. It contains a shopping agent that a business embeds in its app for customers and a merchant agent that staff use to run the back office. By default its code calls the Anthropic API. A deployment that needs GCP Vertex AI, AWS Bedrock, Microsoft Foundry, or an in-house gateway changes one place in whichever runtime path it uses. The deployment guide, `docs/deployment.md`, covers both roles. Its examples use the shopping names, and `MerchantAgent`, `merchant_agent_sdk`, and `merchant-agent/managed-agents/` replace them one for one.

The three runtime paths differ in reach. The Messages API runtimes and the Agent SDK runtimes work on all five platforms. Managed Agents runs on Anthropic-operated infrastructure and therefore has no Vertex, Bedrock, or Foundry variant. It works on the Anthropic API and on an in-house gateway, the latter through a pass-through proxy for the deploy script and session endpoints. The deploy script reads its endpoint from `ANTHROPIC_API_URL`.

The model itself is only a string in the config. Both role configs have `model` and `memory_model`, and the merchant config also has `analysis_model`. The SDK runtimes copy the model into their options, while the manifests record it as `model.id` in `agent.yaml`. Because the runtimes read nothing from the id except the Claude version, changing platform is a config change.

Ids are written differently from one platform to another, so the guide advises confirming them against the platform's catalog. AWS Bedrock has two forms. Its Mantle endpoint speaks the Messages API and accepts dateless ids from its own lineup, written `anthropic.<SERVED_MODEL>`. Its Invoke API accepts inference-profile ids from the account's catalog. These carry a region prefix, and older ones are dated and end in `-v1:0`.